**Seeing a Stable MCP extension change before it lands**

Implementers of a Stable Model Context Protocol (MCP) extension need known dates for behavior changes and a way to preview them. The date is supplied by the core protocol: nothing new applies until a core revision is released. Since every request declares its protocol revision, peers on an earlier revision are not broken. The preview is the extension's `draft/` directory, where pending changes can be read in advance. Both rules belong to SEP-3392, Extension Lifecycle, created on 2026-09-25.